**Architecture decision record: JSON labels for product reviews on the Claude API**

*Context.* A review classifier needs JSON with a `sentiment` value of `positive`, `neutral` or `negative`. It currently runs on Claude Opus 4.5, which is deprecated on Anthropic-operated platforms, and relies on a prefill: an `assistant` message placed last in `messages` whose text Claude continues. One edit already broke it. A space left at the end of the prefill produced a 400 error, because Claude 4.5 and earlier models reject a prefill that ends with whitespace. The error's `message` named the cause.

*Option rejected: keep the prefill and add a schema.* Structured outputs make a response follow a JSON schema and are set through `output_config.format`. On Claude 4.5 and earlier models, that field together with a prefill returns a 400 error, again explained in its `message`.

*Decision.* The prefill is removed, and `messages` closes with the `user` message holding the review. This is the starting point for any prefill replacement, and the approach then depends on the response wanted. Here the goal is schema-following JSON, so structured outputs are the fit. The schema lists the three labels in an `enum`, which restricts `sentiment` to those options.

*Consequences.* The request no longer depends on a feature that models newer than Claude 4.5 answer with a 400 error. One exception needs handling: on Claude 5.5 and earlier models, the `enum` limit doesn't extend to capitalization. While the classifier runs on such a model, its code lowercases the label before comparing it.